Don't drop a slow job just because Claude ended its turn. Claude Haiku 5.5, like other supported models, may finish its turn to answer the user, or call the application's wait tool when it has nothing more to do, while a test run is still in progress. Neither action closes the test call on the Messages API. It stays running until your application delivers the outcome in a later message, which is how open calls behave in async tools.